**Q: A teammate told me that `/review` and `/code-review` in Claude Code are now the same command. Is that true, and how do I choose how hard it looks?**

Your teammate is right. Claude Code 2.1.223 made `/review` an alias of `/code-review`, which reviews either the current diff or a pull request. The form for a PR takes an effort level and the PR number:

```
/code-review <level> <pr#>
```

For a deep review that runs in the cloud, use `/code-review ultra`. The same release also made the effort level carry over: running `/code-review` with no level reuses the level that you typed last. To change it, type a level explicitly, as in `/code-review high`.